**"Invalid access token" from a Zoom User OAuth app**

A Zoom app that authenticates with User OAuth (the Authorization Code flow) and requests a path containing an explicit user ID, such as `GET /v2/users/abc123/meetings`, gets back the error "Invalid access token". The fix is to drop the ID and write `GET /v2/users/me/meetings`. Apps of this type are required to use the `me` keyword in place of `userId`, a rule stated in the Zoom plugin's authentication-flows guide in Anthropic's knowledge-work-plugins repository.